Connecting AI agents to Azure services is the stated purpose of one plugin on the Claude marketplace, whose listing calls that connection "seamless." To make the connection, the listing says, the plugin implements the Model Context Protocol (MCP) specification, found at modelcontextprotocol.io. The same listing states that all of the Azure MCP tools come in a single server. That plugin is the Azure MCP Server.